An engineering manager wants to show her team a fair before-and-after: an agent that forgets between conversations, then that same agent remembering. If she swapped in a different agent for the second half, nobody could tell what caused the change.

Step 2b of the "Agents that remember" workshop in Anthropic's cwc-workshops repository fits this need. The workshop first runs two Claude Managed Agents sessions with no memory: a write test that tells the agent about a talk, and a recall test that asks about it and finds the agent has no idea. Step 2b repeats both tests with one memory store attached to both sessions. A memory store is a persistent store that the agent reads and writes across sessions, and sharing it gives the two sessions shared memory.

The agent (`$AGENT`) and environment (`$ENV`) stay the same as in the baseline. Only the sessions, `SES_C` and `SES_D`, are new.